A trial that leaves out a whole group of people, for example elderly or pediatric populations, women or minorities, has to explain why. The explanation needs to be clear and compelling and must show that including the group is inappropriate given either the participants' health or the research purpose. A statement on equitable selection, or the justification for the exclusion, goes in the protocol as well. These instructions come from Section 5.2 of the NIH-FDA Phase 2/3 clinical trial protocol template, bundled with the clinical-trial-protocol skill in Anthropic's anthropics/healthcare repository.